**Trusting Claude as a Google Workspace admin**

Employees of a Google Workspace organization who can't get Claude's Google connectors to work may need their Workspace admin to mark Claude as trusted. Under Security > Access and data control > API controls > Manage third-party app access, the admin clicks "Add app," chooses "OAuth App Name," looks up "Claude," and sets it to "Trusted." Google's policy takes approximately 15 minutes to propagate, after which users retry the connection. One sign of this problem is the message "Access blocked: your institution's admin needs to review Claude for Google Drive."